An engineering consultancy labels its work by customer, but half the projects have no label and the rest spell the same customer three ways. The administrator, Lena, wants a fixed list and no skipped labels.

Each entry of the beta `usageTags` key in Claude Desktop on 3P (third-party deployments, since version 18.57950.0) has settings for this. `values` is a list that users pick from; if it is unset, they type any text. `required` makes users fill in the tag to create a project. `chatsAndSessions` controls whether users can tag a chat or session outside a project, and takes `off` (the default), `optional` or `required`.

```json
{
  "usageTags": [
    {
      "name": "client",
      "values": ["northwind", "harbor-rail"],
      "required": true,
      "chatsAndSessions": "optional"
    }
  ]
}
```

Lena's projects now need a listed customer, while tagging standalone chats and sessions stays voluntary.